**Q: Am I right that a Strand AI connection in Claude is tied to a single account, not to several at once?**

Yes, that's correct. The Strand AI connector for Claude, which predicts spatial proteomics from H&E histology slides, authenticates through OAuth, an authorization protocol. In Strand AI's words, "OAuth binds each connection to one Strand AI user and organization." Each connection therefore corresponds to exactly one user identity and one organization on the Strand AI side, and a single connection does not span multiple Strand AI users or multiple organizations.